An agency developer has been given a sprint to bring a client's webinar site onto a newer Zoom release and is drafting the preparation tasks for the ticket.

The Zoom plugin's SDK Upgrade Guide, a partner-built reference in Anthropic's knowledge-work-plugins repository, lists four things to do before upgrading a Meeting SDK or Video SDK version. First, read the changelog for the target version. Second, note its breaking changes and deprecations. Third, test in a development environment. Fourth, plan the migration for deprecated APIs.

The first step can start at https://developers.zoom.us/changelog/, which the guide names as the primary changelog URL. As an example of the fourth step, the guide lists `ZoomMtg.init()` being replaced by `client.init()` in Web SDK 3.x, the sort of call the developer would add to the migration plan.